**The `usage` field in a Bedrock List Sessions response**

`usage` is a field on each session returned by the beta List Sessions endpoint for Managed Agents on Amazon Bedrock (`GET /anthropic/v1/sessions`). It reports cumulative token usage for the session and can be null. A list returns only two optional int64 numbers in it: `input_tokens`, the total input tokens consumed across all turns, and `output_tokens`, the total output tokens generated across all turns.

```json
{ "usage": { "input_tokens": 0, "output_tokens": 0 } }
```